**Post-incident review: we studied the wrong workflow**

*Setting.* A Claude Managed Agents (beta) session with dynamic workflows, in which the agent writes a workflow and runs it in phases over several threads, produced a catalog cleanup that skipped many product records.

*What happened.* Once the session was idle with no run open, an engineer asked the agent to print the workflow behind that run. The agent could not. The engineer then had it redo the cleanup, obtained a workflow from the second run, and proposed fixes based on that text.

*First finding.* The primary thread's stream showed an `agent.thread_context_compacted` event after the run had started. A printed workflow is written out from the agent's own context, and after a compaction on the primary thread the agent may no longer hold it. The failure to print fits that.

*Second finding.* Repeating the job could never have recovered the original. Each new run has a new workflow, so the proposed fixes addressed text that the faulty run had not used.

*Third finding.* The printout was filed as if it were a log. It is the agent's copy and not a record. Nobody compared its phase names with the `workflow_run.created` event of the run in question, which is the check that ties a printout to a run. That event cuts names to 64 characters, so longer names match only up to that length.

*What we do now.* We treat the workflow as unobtainable when the agent has lost it, the names fail to match, the session is archived, a run is still open, or no run has taken place. In those cases we reason from the run's events and threads and mark each conclusion as an inference.